The TomTom Maps MCP Server, listed in the Claude marketplace, includes seven search tools: `tomtom-fuzzy-search`, `tomtom-poi-search`, `tomtom-nearby`, `tomtom-poi-categories`, `tomtom-area-search`, `tomtom-ev-search` and `tomtom-search-along-route`. Search is one of the TomTom location services that the listing says the server gives access to, and these tools make up seven of the 15 that it names.